A warehouse-inventory startup runs its assistant through Claude Platform on AWS. Its status page marks a retailer as clear whenever the retailer's record shows no limits from Anthropic, and the support team treats that mark as final when a retailer complains.

The record is a user profile, which represents one end customer and has two enforcement fields. `enforcement_status` summarizes open enforcement actions, meaning restrictions or bans from Anthropic, and `enforcement_actions` lists them. On Claude Platform on AWS, these fields don't always report actions. An `unrestricted` value or an empty list there isn't proof that the retailer has no action open.

The status page should label the mark as incomplete for this platform. When the team asks Anthropic about a refused request, it should include the request ID and the user profile's ID.